**Two places to configure Claude Code for Claude for Government**

Setting up the Claude Code command-line tool for Claude for Government, where it is in early access, involves two locations. Settings that belong to the whole organization live on the **Config** page. Pointing users at the agency's own Claude for Government sign-in is done per machine, whether it runs macOS, Windows, or Linux, and the mechanism for that is Claude Code's managed settings.